Prompts and responses keep being retained by Anthropic in a workspace even after approval, if you enabled retention there while waiting. This affects organizations with Legacy zero data retention that have no exemption yet and want Covered Models (models that require data retention) during review of their Enterprise Frontier Safeguards (beta) application, a period when those models work only with retention. The setting is 30-day retention for a workspace, and it remains active until you change it on the Data retention page of the Console.